Kofi deleted his local copy of an older release of his team's add-on and wants it back from the Anthropic organization. His first TypeScript attempt passed the add-on's ID as the first argument, which is the wrong value for these calls.

The Anthropic TypeScript SDK addresses a single plugin version by the version itself. `client.organization.plugins.versions.retrieve(version, { ...params })` returns a `PluginVersion` from GET /v1/organizations/plugins/{plugin_id}/versions/{version}. For the content, `client.organization.plugins.versions.download(version, { ...params })` returns a `Response` from GET /v1/organizations/plugins/{plugin_id}/versions/{version}/content.

```ts
const info = await client.organization.plugins.versions.retrieve(version, { ...params });
const content = await client.organization.plugins.versions.download(version, { ...params });
```

With `client` as the SDK client, both calls take the version first, not the plugin ID, even though the plugin ID comes earlier in the URL path.